The head of a discovery group has two projects on her list. One is a small-protein binder against a human therapeutic target. The other involves a protein from a pathogen. She wonders whether one kind of access covers both.

The guide to Binder Gauntlet, the binder-design skill in the anthropics/life-sciences repository, separates them. De novo binder design against a human therapeutic target with open-source tools runs on the program's Standard Use grant, and the guide does not need the High-risk Use add-on. Toxins, pathogen proteins and anything an institution handles under enhanced containment are, in the guide's words, "a different project". For her second project, the guide gives two instructions: ask the program contact before declaring the work, and do not run it under the guide's statement. The first project can go ahead if her organisation's declared and approved use case covers it.